# Self-test: workspaces and regions in the Anthropic Terraform provider

**1. You are starting on Claude Platform on AWS (`platform = "aws"`) with no workspace. Where is the first one created, and what goes in `aws_region`?**
It is created in the AWS Console. `aws_region` takes that workspace's AWS region.

**2. On the same platform, a provider block has `aws_region = "us-west-2"` and the configuration declares an `anthropic_workspace` resource. Where is the workspace created, and how is it used afterward?**
It is created in `us-west-2`, the block's region. Apply that configuration first, then write the new workspace's ID into the provider block of a second configuration.

**3. What is wrong with this block for Claude Models on Google Cloud (Anthropic managed)?**

```hcl
provider "anthropic" {
  platform             = "google_cloud"
  google_cloud_project = "my-project-id"
}
```

It lacks `workspace_id`. That argument is required along with `platform` and `google_cloud_project`, so add a line such as `workspace_id = "wrkspc_01AbCdEf23GhIj"`.

**4. Which workspaces may that Google Cloud block name?**
It may name the Default Workspace, a workspace made in the Claude Console, or one that `anthropic_workspace` created in a separate Terraform configuration.

**5. With Claude Managed Agents on Amazon Bedrock (`platform = "bedrock"`), a run that deletes a resource ends in `Cannot tell whether the resource exists`. What is the next step?**
Verify `aws_region` and `workspace_id`, then repeat the command. Either the AWS account doesn't have Claude Managed Agents in that region, or the Amazon Bedrock project named by `workspace_id` doesn't exist. Runs that read a resource stop the same way. The resource remains in Terraform state, and `terraform state rm` is reserved for a resource that is gone.